**Checking content coverage in a Claude-generated legal summary**

Suppose a developer wants to know how well a Claude-generated summary of a contract covers the content that a legal expert put into a reference summary of the same contract. That question is about coverage, and it calls for a recall-oriented measure of the overlap between the two texts. ROUGE scores provide that measure: they compare the generated summary with the expert-created reference and concentrate mainly on recall. They can be included in the empirical evaluation of a legal summarization prompt before production.